`inline_agents` decides whether a Claude Managed Agents (beta) agent of type `multiagent_20261001` may delegate to agents it defines itself. Setting `subagents.inline_agents` to `{"type": "disabled"}` ends that kind of delegation and leaves the roster, the list of agents declared on the coordinator, in place. The broader `subagents: {"type": "disabled"}` switches the roster off as well. With dynamic workflows on, `inline_agents` must also be disabled under `workflows`, and the workers are then listed in `workflows.predefined_agents`.